**Zoom Contact Center DNC list: how to add or remove phone numbers?**

All of it happens on one path, which takes the ID of the campaign's DNC list:

```
GET    /contact_center/outbound_campaign/dnc_lists/{dncListId}/phones   listCampaignDncListPhones
POST   /contact_center/outbound_campaign/dnc_lists/{dncListId}/phones   batchCreateCampaignDncListPhones
DELETE /contact_center/outbound_campaign/dnc_lists/{dncListId}/phones   batchDeleteCampaignDncListPhone
```

GET lists the campaign DNC phone numbers. POST and DELETE are both batch operations, one creating phones on the list and the other deleting them. Watch the spelling of the operation IDs, since the delete ID ends in singular `Phone` while the other two end in `Phones`. The Contact Center reference in the partner-built Zoom plugin for Claude places these under the Campaigns tag.